A selection record in the `supplier-quote-request` skill of Claude for Manufacturing covers the buyer's supplier decision and nothing else. It is not a purchase order, so nothing is written to the ERP. It is not an award notice, so nothing goes to any supplier until the buyer sends a drafted one. It does not cover a later bid either: a restated or late bid that arrives after the decision is shown, and the record is not changed unless the buyer decides again.